`POST /v1/sessions` (`sessions.create()` in the SDKs) is the per-run call in Claude Managed Agents (beta). Its `agent` field names the pre-created agent config and accepts two forms:

```
agent: "agent_abc123"                  // string shorthand: latest version
agent: {type: "agent", id, version}    // object form: explicit version
```

The string form gives the new session whatever agent version is latest. With the object form, the session is pinned to the version that the caller supplies.